**A real organization can still come back as not found**

An organization UUID can be correct and still produce a not-found error when its security posture is requested from the Claude Compliance API. This happens if the API key cannot read that organization, or if the organization's security controls are not available. A UUID that matches no organization gives the same result. All three return 404 from `GET /v1/compliance/organizations/{organization_id}/security_posture`. Exceeding a rate limit is reported separately, with status 429.